**Doesn't the vector database just scan my documents for the words in the user's question?**

No. In the retrieval-augmented generation (RAG) flow taught in Claude Academy's "Building with the Claude API" course, the user's query is first turned into an embedding, which is a vector of numbers. That vector goes to the vector database, and the database returns the stored vector closest to it.

The course illustrates this with two-number vectors. A query embedded as "0.1, 0.89" is sent to the database, which answers with the closest vector it holds, "0.295, 0.955". The two vectors aren't identical; the match rests on closeness. Because the course stores each chunk's original text next to its embedding, the matched vector leads back to readable content.